A new hire reading the history of anthropic-sdk-python wants to know which commits a tool produced and what the tool's output looked like before people added to it.

The commit messages tell her. Every commit that the SDK's code generator produced carries a trailer, a labelled line in the commit message, of the form `Stainless-Generated-From: <sha>`. A hand-written commit has none. The SHA in the trailer identifies the generator's own output for that commit, with no custom code in it, which makes it a clean baseline for telling generated lines from custom ones. This command finds the latest one:

```sh
git log -1 --grep='Stainless-Generated-From' --format='%(trailers:key=Stainless-Generated-From,valueonly)'
```